**Q: Adding error rate as a metric beside accuracy in my claude-api skill eval. Any gotchas when it reaches the full viewer?**

Check its direction. Accuracy improves as it rises, but error rate improves as it falls, and so do latency and cost. Each lower-is-better metric has to read that way on the Summary chart and in the colour scale. If either one implies that higher is better, someone opening `report.html` gets a backwards first impression: the variant with the most errors looks like the winner.

Open the report yourself before sharing it and look at how error rate is presented. If the direction is wrong, correct it in `_state.json` or the runner's `grade` output and rebuild the report.